**Q: Let me check something before I apply this. With the Anthropic provider's webhook list data source, setting `max_items` to 0 gets me everything rather than nothing, right?**

That's right. In the `anthropic_beta_organization_webhooks` data source of the Anthropic Terraform provider (`anthropics/anthropic`, in public beta), `max_items` is an optional Number that sets the maximum number of items to fetch. When it is 0, all items are fetched, and leaving it unset has the same result.

To limit how many webhook endpoints come back in the read-only `items` list, give it a positive number:

```hcl
data "anthropic_beta_organization_webhooks" "some" {
  max_items = 5
}
```

This block fetches at most five endpoints.